**Having Claude for Desktop launch a Kotlin MCP server's JAR**

After `./gradlew build` has produced the Kotlin Model Context Protocol (MCP) weather server's shadow JAR, Claude for Desktop can start it by running `java -jar` with the JAR's absolute path. Windows paths need each backslash escaped in the JSON, as shown below. macOS and Linux use `/ABSOLUTE/PATH/TO/PARENT/FOLDER/weather/build/libs/weather-all.jar` in the same position. The launch instruction is stored as a server named `weather` under `mcpServers` in `claude_desktop_config.json`.

```json
{
  "mcpServers": {
    "weather": {
      "command": "java",
      "args": [
        "-jar",
        "C:\\PATH\\TO\\PARENT\\FOLDER\\weather\\build\\libs\\weather-all.jar"
      ]
    }
  }
}
```